A deal deep-dive is a follow-up request to Claude after it has found comparable opportunities in a connected CRM. The salesperson names the deal that most resembles their own and asks for its full details. Claude can pull all the notes, the timeline of activities, who was involved, how the deal progressed through stages and the final contract terms. A sample request begins, "The Meridian Health deal looks most similar to what I'm working on."